**Two dropdowns, same integration. Same label?** *One sits under a field called "Reviewer", and the other under "Agents". Both launch a Claude Managed Agents session. I'm tight on pixels and want the shortest string.*

The two cases differ. Under the branding guidelines for Claude Managed Agents (beta), "Claude Agent" is the preferred wording for dropdown menus, so it suits both of yours. The shorter "Claude" is allowed when the entry appears within a menu that is already labeled "Agents". Your second dropdown meets that condition, so you can save space there with "Claude". The "Reviewer" dropdown doesn't carry that label, so use "Claude Agent" in it. If you would rather maintain a single string, "Claude Agent" is the one that works in both places.